**An adoption drop that isn't real**

Every quarter, a chief of staff at a consulting firm adds the Chat and Cowork columns in a spreadsheet to show leadership how much Claude is used. This quarter the total has fallen sharply, though teams say they use Claude more than ever.

The firm, on an Enterprise plan, has been moving members to the new unified Claude experience, which combines chat and Cowork. Those members' usage is reported on a separate line, Chat and Cowork unified. When adding up spend, tokens, or messages for Chat and Cowork, she must include that third line, or the numbers will seem to drop as members move over.

Headcount works differently. One person can be active in more than one product, so adding products together can count someone twice. For the number of people, she should use the overall active users count.